The Bitsight MCP server, available through the Bitsight plugin in the Claude marketplace, can make changes in Bitsight, but only with the user's approval. For a write operation, such as creating an alert or updating a vendor record, the exact action and its parameters are shown first. The operation runs only after the user explicitly confirms it.